**My environment isn't in the default namespace: it's `cma-batch`, Helm release `batch`, values in `batch-values.yaml`. How do I adapt the switch to Agent Sandbox `v1beta1` for self-hosted Claude Managed Agents on GKE, and what goes first?**

Deleting the warm pools goes first, then the sandbox chart upgrade, then the restart. Work from the top directory of your server's release archive. With the default names, the sequence is:

```bash
kubectl -n cma delete sandboxwarmpools --all
helm upgrade cma kubernetes/chart --namespace cma -f cma-values.yaml --wait
kubectl -n cma rollout restart deployment
```

Each environment substitutes its own namespace, Helm release, values files and `--set` options, so yours becomes:

```bash
kubectl -n cma-batch delete sandboxwarmpools --all
helm upgrade batch kubernetes/chart --namespace cma-batch -f batch-values.yaml --wait
kubectl -n cma-batch rollout restart deployment
```

Add any `--set` options that this environment uses. Continue only after the upgrade succeeds.